**An HTTP wrapper that gives up too early**

A film post-production studio routes all its calls through a shared wrapper that abandons a request whenever the server advises against retrying. An upload of its subtitle-style plugin returned a `500` with `x-should-retry: false`, the job ended, and nobody knows whether the new version exists.

In the Plugins API on Claude Platform, `x-should-retry: false` only warns against repeating the request without a check. The checks for whether an upload was stored still apply:

* **Create a plugin:** send the create again, because the response (success or `409 plugin_name_taken`) is the check.
* **Create a version:** list the versions newer than the `latest_version_id` that you recorded, go on with one that is yours, and otherwise upload again.

One case does end the attempts. If a repeated upload after `registration_pending` returns `registration_pending` again with `x-should-retry: false`, stop and contact support with the `request_id`.